**`"allowed_callers": ["direct"]`**

`allowed_callers` set to `["direct"]` keeps a tool out of reach of Claude's code under programmatic tool calling on the Claude Messages API. Omitting the field has the same effect. In both cases Claude calls the tool directly, and a direct call can be async: the application may answer it with `status: "running"` and send the outcome later. The setting suits slow tools, because calls from code can't be async. It goes in the tool's JSON definition:

```json
"allowed_callers": ["direct"]
```